**After an MCP has been chosen: connect, then configure**

Once the user's MCP is identified, two things remain. An MCP that isn't yet connected calls for `suggest_connectors`, which shows the user a Connect button, and Claude is told to make that call only under this condition. Then the plugin's MCP config gets updated, with the endpoint taken from the `url` that the directory search tool `search_mcp_registry` returned. These instructions close the MCP workflow of the cowork-plugin-customizer skill, part of Anthropic's cowork-plugin-management plugin.